**`user_profile_billing_not_authorized` or `authentication_error`: no fixed order**

A 403 `user_profile_billing_not_authorized` and a 401 `authentication_error` can both come back from the Claude API once a linked billing connection has ended. A connection, in this Claude Platform beta, is the record that ties a customer's Claude organization to one of your user profiles. Each request that uses the ended connection's access token can receive either error, and there is no set sequence between them.